A similar dispute can come up again later, so a matter's identifier has to stay stable when that happens. The Litigation Counsel Plugin (`litigation-legal` in the anthropics/claude-for-legal repository) handles this by putting the year at the end of the name, as in the sample names `ftc-inquiry-2026` and `acme-v-us-2026`. The rest of the name is written in lowercase with hyphens. This identifier is called the matter slug, and the per-matter folder must match it exactly.